To make a new document from a Claude conversation, the available tools are `pandadoc_documents_create` and `pandadoc_documents_create_from_markdown`. Editing falls to `pandadoc_documents_update`, sending to `pandadoc_documents_send`, and altering a document's status to `pandadoc_documents_status_change`. These five belong to the PandaDoc connector, which the Claude Marketplace lists for creating, sending, signing and tracking documents.